An operations engineer at a university is setting up a nightly job that records new releases of the campus Claude plugins, and he has to tell the account owner what kind of key the job needs.

The job calls List Plugin Versions in the Claude Plugins API, `GET /v1/organizations/plugins/{plugin_id}/versions`. That endpoint accepts either of two credential types. The first is an Admin API key holding the `read:plugins` scope or the `read:org_audit` scope. The second is a Compliance Access Key holding the `read:compliance_org_data` scope, and that scope is accepted only while the Compliance API is enabled. A job built on the second type therefore depends on the Compliance API staying on, so he asks for an Admin API key with `read:plugins`.

The Plugins API requires a Claude Enterprise organization. Claude Platform (Claude Console) organizations and organizations with HIPAA readiness enabled are excluded.